**Permanent data loss when uninstalling Claude Science on Windows**

One form of the Windows uninstall for the Claude Science desktop app, which has closed, destroys data without using the Recycle Bin. It takes projects, artifacts, conversation history and any other contents of that folder, personal files included. To remove only the app and hold on to your work, run:

```bash
claude-science uninstall
```

The destructive behavior comes from adding the `--purge` flag, as in `claude-science uninstall --purge`.